**`page` on List Vaults**

`page` is the optional string query parameter used for pagination on List Vaults (`GET /v1/vaults`), a beta endpoint of the Claude API. Leaving it out returns the first page. To move forward, take the `next_page` value from the previous List Vaults response and send it as `page`.

```bash
curl "https://api.anthropic.com/v1/vaults?page=page_MjAyNS0wNS0xNFQwMDowMDowMFo=" \
    -H 'anthropic-version: 2026-10-21' \
    -H 'anthropic-beta: managed-agents-2026-04-01' \
    -H "Authorization: Bearer $ANTHROPIC_API_KEY"
```